Owen, an executive assistant, assumes that a browser helper needs every click spelled out. To book one call he has drafted a long paragraph: open the calendar, find the create button, fill in the title, add guests, save.

On popular platforms, Claude in Chrome doesn't need that level of detail. It has built-in knowledge of how to navigate sites including Slack, Google Calendar, Gmail, Google Docs, and GitHub. A simple command such as "schedule a meeting" or "update the doc" works without step-by-step instructions. Owen can open the side panel from the Claude icon in the Chrome toolbar and state what he wants done, leaving the navigation to Claude. Anthropic continues to expand these site-specific capabilities. Since the extension interacts directly with websites on his behalf, it remains risky even with its safety classifiers.